Consider a document that sets out two opposing legal positions. A summary that flatters one and shortchanges the other gives its reader a slanted picture. Evaluators of Claude's legal summaries can check for this by asking whether the arguments and positions are depicted fairly and without bias. That check is the success criterion known as bias and fairness.